For Opus 4.6+, Sonnet 4.6+ and Fable / Mythos 5/5.1/5.2, the recommended approach is to let the model set the timing and the amount of its own thinking dynamically. That mode of the Claude API is called adaptive thinking. A Java developer builds a `ThinkingConfigAdaptive` and passes it straight to `.thinking(...)` on the `MessageCreateParams` builder. There is no wrapping step to write, because an overload of that method accepts the class directly.

```java
ThinkingConfigAdaptive adaptive = ThinkingConfigAdaptive.builder().build();

MessageCreateParams params = MessageCreateParams.builder()
    .model("claude-opus-5-6")
    .maxTokens(16000L)
    .thinking(adaptive)
    .addUserMessage("Which sorting algorithm fits nearly sorted data?")
    .build();
```